A price range, a duration, a running order, a list of what gets tested and a description of what exists at the finish: a user normally sees all of this, at roughly a screenful's length, before many latency changes are compared on a Claude API workload. The included and excluded changes, the measuring budget and the per-task cost limit are settled alongside it. This short document is the plan agreed in the first stage of the measured search.